No major backend rework was needed before one localization company began deploying Claude, and it quickly stood up an A/B test framework and evaluated numerous language pairs along the way. Its claude.com case study credits Anthropic's clear documentation and stable API performance for the straightforward integration. The company is Lokalise, whose CMO, Etgar Bonar, said that fitting Claude to the existing model infrastructure required minimal adaptation.